# Code review: a Windows startup script for Claude Code

A teammate whose group uses Claude Code through Bedrock submitted this PowerShell script:

```powershell
$env:CLAUDE_CODE_USE_POWERSHELL_TOOL = "0"
claude plugin disable <plugin>
claude --bg --dangerously-skip-permissions
claude agents
```

**Line 1.** The pull request says the goal is to respect the machine's execution policy, but this variable opts out of the PowerShell tool itself, which Claude Code 2.1.143 (May 15, 2026) enabled by default on Windows for Bedrock, Vertex and Foundry users. That release also had the tool pass `-ExecutionPolicy Bypass`. The opt-out for that is `CLAUDE_CODE_POWERSHELL_RESPECT_EXECUTION_POLICY=1`.

**Line 2.** The script assumes success. Since 2.1.143 added dependency enforcement, the command was refused if another enabled plugin relied on the target, and a copy-pasteable disable-chain hint was given. The counterpart, `claude plugin enable`, force-enabled transitive dependencies.

**Line 3.** Confirm that this is intended to last. In 2.1.143 this flag combination began to persist across retire and wake. The same release made `/bg` and `←`-detach preserve the related flag `--allow-dangerously-skip-permissions`, leaving bypass-permissions in the forked worker's Shift+Tab cycle. If a configured default mode is all that is wanted, note that sessions launched from `claude agents` honored `permissions.defaultMode` from settings.json, a value that auto mode had previously overridden.

**Line 4.** The author wants output for a status bar. Version 2.1.145 (May 19, 2026) added `claude agents --json` for this, listing live sessions as JSON for status bars, session pickers and tmux-resurrect. For a person watching, that version also showed the awaiting-input count in the dashboard's terminal tab title.